During a design review, a team lead proposes a custom "you forgot a field" error number for the team's Model Context Protocol (MCP) invoicing server. It would fire whenever a client skips one of the server's questions.

The authors of Multi Round-Trip Requests (MCP proposal SEP-2322, Final, created 2026-02-03) discussed a specific application-level error code for this case and decided against it. Their reason was that the client may not have enough information to recover in all scenarios.

They chose to rely on the existing mechanism, `InputRequiredResult`, the response in which a server lists what it needs under `inputRequests`. Because the server requests the necessary information again, a client can always recover. The team drops the custom code, re-asks for needed input, and keeps `JSONRPCErrorResponse` for protocol errors like malformed JSON. They consult the current MCP specification for anything changed since finalization.